A crossword-clue generator for Mac is pinned to one version of its Claude dependency until the next release window. Its developer has a model ID to test, but the installed package has no constant for it.

He doesn't have to wait. In Claude for Foundation Models (the beta Swift package for Apple's Foundation Models framework on the OS 27 betas), an ID that isn't compiled in can be used by building a `ClaudeModel` and declaring what that model accepts:

```swift
let model = ClaudeModel(
  id: "claude-experimental-x",
  capabilities: .init(samplingParams: false, effortLevels: [.low, .high])
)
ClaudeLanguageModel(name: model, auth: auth)
```

The ID above is a placeholder. No shorthand guesses the capabilities, and sending a field that a model rejects is a hard error, so his declaration must be right. Constants for new models come with package releases, and `ClaudeModel` in Xcode shows the current list.